Nothing in the code has changed, yet a beekeeper's Ruby script for summarising hive-inspection notes has gone from working to being refused with a 401. Its author signed in earlier with `ant auth login` and is now tempted to generate an API key and paste it in.

The cause is a limit of the `anthropic` gem, the Anthropic Ruby SDK. Through at least version 2.22.0, the client reads an `ant auth login` sign-in but never renews it. `ant auth status` reports an `expires` time, and after that time the gem's calls to the Claude API fail with a 401.

The sign-in is still good, so switching to a key is the wrong fix. Renewing it takes one command:

```bash
ant models list
```

Should that command fail, the author signs in again with `ant auth login`.